`400 invalid_request_error` from `POST /v1/oauth/token`, the Workload Identity Federation token exchange endpoint on Claude Platform, signals a badly formed request. It has three triggers: a malformed `federation_rule_id` (the `fdrl_` ID of the rule to evaluate), a missing required field, or a `workspace_id` that is neither a well-formed `wrkspc_...` ID nor the literal `default`. The response message states the problem directly. Anthropic rejects these requests before confirming the rule's organization, so the Claude Console authentication history holds no entry for them.